Three retries, three identical errors. A developer at a moving company keeps rerunning the check on an inventory-listing plugin synchronized from Git, convinced that the wording in the files is fine and the error is a glitch.

The wording was never examined. In Claude Platform's Plugins API, a content scan with `status` `errored` and `reason` `scan_invalid_archive` means the scan refused or could not process the version's archive, so it never checked what the files say. Running the scan again does not help.

The archive has to be fixed: change the files, then store a new version. One cause is very repetitive content. Another is two file paths that differ only in letter case, Unicode normalization, or trailing dots and spaces, such as `Read.md` and `read.md`; renaming one of them solves that. For a Git-synchronized marketplace, the next synchronization stores the new version.